**`Edit(/src/**)`, `Edit(src/components/**)` and `Edit(**/src/**)` in Claude Code**

These three Claude Code patterns match at the same depth whether they appear in an allow, ask or deny rule. `Edit(/src/**)` and `Edit(src/components/**)` match only at their anchored location. `Edit(**/src/**)` matches at any depth, including a nested file such as `vendor/pkg/src/lib.js`. The exception is a relative pattern with one directory before `/**`, such as `src/**`, which reaches deeper in deny and ask rules than in allow rules.

```json
{
  "permissions": {
    "deny": [
      "Edit(/src/**)"
    ]
  }
}
```